Reading a session log, a knowledge-management lead at a firm sees a short gap between the moment Claude launched a research run and the first time it asked about progress. He wonders if something stalled. The pause is prescribed by the `cocounsel-legal:deep-research` skill of the CoCounsel Legal plugin.

Research begins with this MCP call, which returns a `conversation_id` and an initial `status`:

```
legal_research_start_deep_research(query, jurisdictions)
```

The skill then tells Claude to save the `conversation_id`, since subsequent calls need it. The next step is to call check_deep_research_status with that ID. Before this first status check, Claude is to wait about 10 seconds, and the skill gives the reason: the server is still setting up the Westlaw Deep Research run.